**Q: As I understand it, once an MCP task asks for input, my client has to supply it. What if the user just walks away?**

Your client is not forced to answer. In the persistent workflow of Model Context Protocol SEP-2322 (Multi Round-Trip Requests, Final, created 2026-02-03), where long-running work is handled as a Task, clients MAY choose not to fulfill the input requests, and in that case they can cancel the task.

The firm obligation comes earlier: when `tasks/get` reports `input_required`, the client MUST call `tasks/result` to retrieve the requests. Sending answers through `tasks/input_response` is a SHOULD, and declining is explicitly allowed. Since the SEP preserves the design as it was accepted, confirm the rule against the current MCP specification.